Suppose a whole team should use the same Claude Code plugin in a shared repository, such as a code intelligence plugin that gives Claude language server lookups. Two steps are involved. Each developer installs the plugin, and the repository switches it on for all of them. The repository-wide step is done by adding the plugin to the `enabledPlugins` project setting, and doing so leaves the individual install still required.